**Decision guide: how many items to test with the sox-testing skill**

Anthropic's sox-testing skill (Finance & Accounting plugin, anthropics/knowledge-work-plugins repository) recommends SOX 404 sample sizes starting from how often a control operates.

**First question: what is the control's frequency?**

| Frequency | Approx. population | Recommended sample |
|---|---|---|
| Annual | 1 | 1 (test the instance) |
| Quarterly | 4 | 2 |
| Monthly | 12 | 2-4 |
| Weekly | 52 | 5-15 |
| Daily | ~250 | 20-40 |
| Per-transaction | Varies | 25-60 |

The monthly, weekly and daily ranges are settled based on risk. The per-transaction range depends on both risk and volume.

**Second question: does anything call for a larger sample?**

- If the control is higher risk, it requires a larger sample.
- If the control had deficiencies in prior-year results, it needs a larger sample.
- If external auditors rely on the control, it may need a larger sample. The skill words this factor as a possibility, less firmly than the other two.

**Third question: do particular items carry specific risk?** If so, the skill offers targeted selection, which supplements random selection for risk-based testing. It picks items with risk characteristics such as a high dollar amount, an unusual nature or period-end timing. The rationale for those targeted selections must be documented.

The skill assists with SOX workflows and gives no audit or legal advice; its workpapers and assessments should be reviewed by qualified financial professionals before use in audit documentation.